**Comparison: private CA certificates on Kubernetes and Docker Compose**

Self-hosted Claude Managed Agents connects to Model Context Protocol (MCP) servers for agent tools, and an agent's MCP server URL must use HTTPS unless the host is a loopback address. When your own certificate authority (CA) signed the host's certificate, the server needs the authority's certificate, saved as `ca.pem`. Each install type begins by checking for an existing setting.

| | Kubernetes | Docker Compose |
|---|---|---|
| Setting to check | `server.trustedCA.configMapName` in the server values file | `SSL_CERT_FILE` in `.env` |
| If it is set | Add the certificate to that ConfigMap's `ca.pem` | Add the certificate to the named file |
| Value to use if unset | `cma-trusted-ca` | `/etc/cma-server/ca.pem` |

On Kubernetes with the value previously unset, one command creates the ConfigMap:

```bash
kubectl -n cma-server create configmap cma-trusted-ca --from-file=ca.pem
```

Docker Compose takes more steps because the file has to be mounted in the container. Put `ca.pem` beside `docker-compose.yml` and run `chmod go+r ca.pem`. Uncomment the mount to `/etc/cma-server/ca.pem`, and copy that mount into the `volumes:` list of the `cma-server` service if the service defines one. After setting `SSL_CERT_FILE=/etc/cma-server/ca.pem` in `.env`, recreate the service:

```bash
docker compose up -d --force-recreate cma-server
```

Two conditions apply to that command. The terminal must be free of `ANTHROPIC_`, `CMA_`, `SSL_CERT_`, and proxy variables, and the command must use the same `COMPOSE_FILE` value or `-f` options as the original start of the stack.